**Q: I've been looking at the X Ads by Markifact plugin for Claude, and I got the impression it only writes plain text ads and I'd have to handle anything visual myself. Is that right?**

No, the plugin is described as covering more than text. According to its Claude marketplace listing, X Ads by Markifact uses Markifact's X Ads (Twitter Ads) MCP, a Model Context Protocol connector, to build ads in four formats: text, image, video and carousel. The same listing says it also builds campaigns and ad groups, so its scope extends beyond individual ads. Whichever format or level you are working on, Markifact's description states that each change is held until you approve it.